# Who can delete what: roles in an EFS Amazon S3 bucket

Enterprise Frontier Safeguards (EFS, in beta) can store data in an Amazon S3 bucket that your organization owns. Anthropic reaches that bucket by assuming IAM roles in your account, and each role has a different power to delete. The bucket keeps object versions, so a delete that leaves the old version behind differs from one that destroys it.

| Actor | What it can delete |
| --- | --- |
| Maintenance role | On Claude Platform, Anthropic uses it to delete objects under `slab/` and `media/`. Its delete only adds a delete marker, and the old version stays. |
| Media-erasure role | Object versions under `media/`, permanently. |
| Transcripts and review roles | Transcripts, Safety Cases, summaries, and Safety Notices, permanently. They can't permanently delete your team's responses. |
| Lifecycle rules | Each old version left by a maintenance-role delete, permanently, at least 3 days later. They then remove the delete marker. |

No role in the table can destroy a version under `slab/`. The bucket policy contains a statement named `NobodyHardDeletesSlabVersions`, which denies `s3:DeleteObjectVersion` under `slab/` to every person and every role. Anthropic's roles get no exemption, and neither do yours. Other prefixes have no comparable statement in the policy.

That leaves the lifecycle rules as the single path to permanent deletion under `slab/`, on two conditions: versioning remains on, and the policy still includes the statement. Anthropic's roles can't undo either condition, because none of them can edit the bucket policy, versioning, or the lifecycle rules.